**Code review: a `limited` environment for a Claude Managed Agents research agent**

The agent in this change declares an MCP server, uses `packages` in its environment, and is expected to read pages on `www.example.com` with `web_fetch`. The environment, which is the template for the session's container, was submitted with this deny-by-default block:

```json
{
  "networking": {
    "type": "limited",
    "allow_mcp_servers": true
  }
}
```

**Shape.** The block is valid as written, because `allow_package_managers`, `allow_mcp_servers` and `allowed_hosts` are all optional.

**MCP server.** This part is correct. `allow_mcp_servers` would be `false` if omitted, and `true` lets the agent's configured MCP endpoints through without a host entry. The alternative is to list each MCP domain in `allowed_hosts`. With neither, session creation would return a 400 that names the blocked hosts.

**Packages.** This part will fail. `allow_package_managers` is missing and falls back to `false`, so PyPI, npm and similar registries are not permitted. Using `packages` in that state returns a 400. Adding the registry to `allowed_hosts` would not repair it, so the flag must be `true`.

**Web access.** This part also needs a change. `allowed_hosts` lists nothing, so no `web_fetch` call returns a page and no `web_search` call returns a result. The two boolean flags add no hosts for these tools, whatever their values.

Suggested revision:

```json
{
  "networking": {
    "type": "limited",
    "allow_package_managers": true,
    "allow_mcp_servers": true,
    "allowed_hosts": ["www.example.com"]
  }
}
```